Volunteers rotate through the codebase of a community choir's Claude-powered rehearsal-note summarizer, and few of them use the same tools. The organizer wants everything needed to view the quality results to be inside the project folder.

One piece is missing by default. After `/claude-api build-eval`, the committed eval holds the runner, inputs, grader and `.claude/hillclimb/<flow>/` without `traces/`, but the lite report builder that generates `report.html` stays with the claude-api skill. A teammate would normally have to run a `/claude-api` command to extract it first.

Copying `shared/evals/report/build-report-lite.mjs` into the committed eval directory removes that step and makes the eval fully self-contained. The file is 15 KB and has no dependencies. A volunteer then runs the copied file with `node`, passing `.claude/hillclimb/<flow>/` as the argument, and opens the `report.html` that it writes.